A cautious Primary Owner at an architecture practice wants employees to stop attaching work Notion and Slack accounts to personal Claude accounts. He hesitates because he remembers that one domain-related option in Claude Enterprise is permanent, and he wants a change that he can undo.

The permanent option is domain capture, which can't be reversed once enabled. The setting he wants is separate from it and can be turned off at any time. To enable it:

1. Scroll to Connector domain restriction.
2. Toggle on "Restrict verified-domain connectors to your enterprise."

From then on, Claude accounts outside the Enterprise organization are blocked from connecting supported services with an email address on the practice's verified domains. The organization must verify its domain first. Owners, Primary Owners, and custom roles with Identity & Access set to Manage can use the setting.